**`TOOL_LIBRARY`**

`TOOL_LIBRARY` is the Python list that holds the searchable tools in the Claude Cookbook recipe "Tool search with embeddings". Every entry is a dictionary with `name`, `description` and `input_schema`. The schema has `"type": "object"`, a `properties` dictionary and a `required` list. One entry looks like this:

```python
{
    "name": "get_timezone",
    "description": "Get the current timezone and time for a location",
    "input_schema": {
        "type": "object",
        "properties": {
            "location": {
                "type": "string",
                "description": "City name or timezone identifier",
            }
        },
        "required": ["location"],
    },
}
```

The weather tools in the list are `get_weather`, `get_forecast`, `get_timezone` and `get_air_quality`.